Amara is training for her first half marathon. She asked Claude for a little page where she can log her runs, and she wants Tuesday's entry to still be there on Saturday. So far she has been retyping her distances into a notes app as a backup.

What she needs is data storage in a Claude artifact. An artifact is a standalone piece of work that Claude makes beside the chat, such as a small interactive tool, and it can store data between sessions. That makes journals, trackers, and collaborative tools possible, including a running log. Amara can describe the tracker to Claude and say that it should keep her entries between visits.

Her plan and platform matter. Storing data in an artifact is available on Pro, Max, Ultra, Team, and Enterprise plans, on Claude on the web and Claude Desktop. It isn't part of the Free plan.